"Publish to org" in Claude publishes a skill to a Team or Enterprise organization, and it works only for skills that the user created. Skills are packages of specialized knowledge and workflows. Three kinds can't be published: skills that were shared with the user, Anthropic's built-in skills, and skills that the user installed from the organization's library. Publishing also requires that an organization owner has turned on the Publishing setting.